Which class means "the key was rejected" in Java? A developer adding Claude-written book blurbs to a public library's catalogue server guessed `AuthenticationException`, going by another language, and could not find it.

In the Anthropic Java SDK the 401 class is `UnauthorizedException`. All the exception classes sit in the package `com.anthropic.errors.*`, and each matches one kind of Claude API failure:

- 400: `BadRequestException`
- 401: `UnauthorizedException`
- 403: `PermissionDeniedException`
- 404: `NotFoundException`
- 422: `UnprocessableEntityException`
- 429: `RateLimitException`
- 500 and above: `InternalServerException`
- network failure: `AnthropicIoException`

The base class is `AnthropicServiceException`. Capitalization matters for the network class: Java spells it `AnthropicIoException` with a lowercase "o", whereas the C# SDK uses `AnthropicIOException`. For the catalogue server, a clause for `UnauthorizedException` handles the rejected key and is placed ahead of the clause for the base class.